Whether input read from the cache counts toward a workspace's input-token limit in the Claude API depends on the rate limiter type. In the beta workspace rate limits, one type leaves cache reads out of its count, and that type is `input_tokens_per_minute_cache_aware`. Another counts all input tokens with no exception for cache reads, and it is named `input_tokens_per_minute`.